**`sensitivityLabels` and quoted email**

`sensitivityLabels`, the list of Microsoft Purview labels that the local Microsoft 365 connector in Claude Desktop blocks, stops Claude from getting an Outlook email that carries a listed label. It doesn't stop a reply or forward that quotes that email. The reply or forward is blocked only if it carries a listed label itself. Email checks start with Claude Desktop 5.1231.0.